For weeks, a weather app company's results showed a control as `passed` with no attestation, although the event store said a risk had been accepted. Today the attestation appears, and the script is about to close its record silently.

That record is a row 9 placeholder in the Compliance API's daily Security posture check. Row 9 applies when the newest stored Activity Feed activity is `attested`, `changed`, or `renewed` with `accepted_risk`, while the Security posture endpoint shows `attestation` `null` and `status` `passed`, `matches_profile`, or `exceeds_baseline`. The verdict is Expected, and the placeholder, a stand-in keyed on the control alone, is stored.

The attestation showing does resolve the placeholder. If it shows as `failed_check_accepted_risk`, though, the script must flag it for review once, because the risk is in effect.